Crossword constructors who try a new grid-filling website keep asking the same thing on its forum: why do they need yet another login? Many of them mention that they use Claude daily. The site's developer has been experimenting with shorter registration forms, and the complaints continue.

Signing in with Claude addresses the complaint directly. It is a feature of Claude Platform OAuth that lets people both sign up for a product and log in to it with the Claude account they already have, so no new password is created. The developer sets up an OAuth app, the site's registration with Anthropic, for sign-in, lets people sign in from the site, and publishes the app for review to open it to any Claude user. Claude Platform OAuth is a beta: endpoints and behavior can change, and it might not be suitable for production use.